After hearing that the connection "only goes out", a florist's developer begins sketching a job that would push delivery-route data to Claude every few minutes, assuming Claude could never ask the shop's private server anything.

The sketch rests on a misreading. In MCP tunnels on Claude Platform (research preview, access by request), two directions exist and they point opposite ways. The connection is opened from inside: cloudflared, the connector in the florist's network, dials out to the tunnel edge on Cloudflare's network. The requests then flow inward: MCP (Model Context Protocol) requests travel from Anthropic over that established connection, through cloudflared to the proxy, Anthropic's routing component, and on to the route server.

"Outbound-only" describes who initiates the connection, not which way requests move. Requests from Claude can reach the delivery-route MCP server without any push job.